**Avoiding a double reminder across Stripe and QuickBooks**

To avoid chasing one debt twice, records from two systems need to be compared. With Stripe enabled, a customer can turn up as overdue there and also in QuickBooks accounts receivable, and both entries may describe a single invoice. The comparison begins with the invoice number and moves to amount plus due date if the numbers do not match. Any remaining doubt is raised with the owner, and just one reminder goes out. Claude is given this procedure by invoice-chase in Anthropic's small-business plugin.